**Changing a member's organization role in the Claude API**

An organization on Claude Platform has members, and each member holds an organization role. The Claude API changes that role through the Update User endpoint, which is called as `POST /v1/organizations/users/{user_id}`.

Two inputs define the change. The first is in the URL: `user_id` is a path parameter, a string that carries the ID of the User whose role is being updated. The second is in the JSON body: `role` names the new role. It can take five values in total, which are `"billing"`, `"claude_code_user"`, `"developer"`, `"managed"` and `"user"`. No organization type accepts all five, because the accepted values depend on the type of organization. Console and API organizations take `user`, `developer`, `billing` and `claude_code_user`, while Claude Enterprise organizations take `user` and `managed`.

A successful call returns an `OrganizationUser` object that describes the member. A sample 200 response has this shape:

```json
{
  "id": "user_01WxYzAbCdEfGhJkMnPqRsTu",
  "added_at": "2024-10-30T23:58:27.427722Z",
  "email": "user@example.com",
  "name": "Jane Doe",
  "role": "admin",
  "type": "user"
}
```

The sample has six fields: the User's `id`, an `added_at` timestamp, the `email` address, the `name`, the `role`, and a `type` whose value is `"user"`. The `"admin"` value in this sample only illustrates a response. `admin` is not among the five values of the `role` body parameter, and it cannot be assigned through the API.